**What to instrument when piloting a Claude advisor**

An advisor setup on the Claude API has a cheaper executor model run the agent loop and consult a frontier model when a decision is hard. It is one of only two measured ways for two models to beat one, the other being the orchestrator, where a frontier model plans and delegates bulk work to cheaper workers. Both alter the architecture, so a pilot needs proper measurement. Track these four things.

**Consult rate per effort level.** This is the fragile variable. Reducing the executor's effort, the setting that trades cost for intelligence, can take a pairing from consulting on most tasks to consulting on almost none, after which it scores below the executor working alone. Recheck the rate after every effort change.

**Capability gap.** Run each model solo on the eval. The pairing pays only when the distance between them is wide and consultation really happens.

**What triggered each consult.** Record whether a cheap signal prompted the call or the executor decided for itself. Gating works well only with such a signal, because recognizing a hard case takes the very judgment the executor lacks.

**Cache behavior at model boundaries.** Any design that routes a single conversation between models inherits the cost of a mid-conversation switch: the prompt cache starts cold, and reasoning is lost where the new model cannot read the earlier model's thinking blocks.

Two baselines should exist before the pilot begins: an effort sweep on the executor, and a price for the stronger model alone. Anthropic's flagship pairing gained about as much on its coding benchmark as giving the executor more effort did.